**The `@Claude` autocomplete check**

Typing `@Claude` in any Slack channel shows whether the Claude app, which Claude Tag needs, is installed in the workspace. When it is, Slack autocompletes to a Claude app with an app badge. If more than one Claude app appears, ask your Claude admin, who manages the organization's Claude account at claude.ai, which one to use. When nothing autocompletes, or the only match is a person named Claude, the app isn't installed and that admin needs to set it up.